**SEP-2207: the cost of issuing refresh tokens to clients that can't use them**

SEP-2207, the Model Context Protocol (MCP) proposal on refresh token guidance created 2026-02-04, argues against handing refresh tokens to clients that don't support the `refresh_token` grant. It gives two reasons. The first is waste: the Authorization Server, which issues the tokens, spends resources tracking tokens that will never be used. The second is security: those tokens may pose a risk if they are leaked.